An embedded-systems developer porting firmware tools to Rust fears that hundreds of ownership decisions will be made in bulk before he has seen whether the reasoning is sound. The gap inventory prompt in Anthropic's Claude Code Migration Kit builds in an early look. Claude works through the list of sites where the gap appears, taking complex cases first. For each site it traces how the value actually flows through the code and proposes the answer, citing the call sites that prove it: where the value is created, where it changes and where it escapes. The prompt then says, "Do the first 20 rows, then stop and show me before fanning out." The developer therefore reviews twenty cited rows before parallel agents take on the rest of the list.